**First looks at blocking patents and infringement**

Patents that might block a project get a structured first look from `/ip-legal:fto-triage`, a freedom-to-operate (FTO) check that is explicitly "triage, not an opinion"; the agent is the FTO Triager. Infringement questions in trademark, copyright, patent or trade secret go to `/ip-legal:infringement-triage`, which returns "factors, not a finding" and is named the Infringement Triager. The two belong to the `ip-legal` plugin in Anthropic's Claude for Legal.